**Was Otter on Claude from the start? If not, what drove the move, and did it push back their release?**

Otter, the AI Meeting Assistant, came to Claude from another large language model provider. Anthropic's case study on Otter says the company made the decision after carefully evaluating three things: performance, cost and security. As for timing, the release did not slip. The case study acknowledges that switching platforms involved logistics, but it reports that Otter completed the integration with Claude without delaying its launch.